What Claude can see in a company's service records depends on who is asking: it is limited to the tickets, equipment records, procedures and manuals that the signed-in person already has permission to view. The reason is that each request is made with that person's own account and role. This is how access works in the Motherboard connector for Claude.